Arfiti Estonia, a plugin in the Claude marketplace and the Estonia country pack for the Arfiti ERP, covers the annual report with XBRL for the Estonian e-Business Register. Its listing also offers a guided build of a full year's books. These two items sit alongside the plugin's coverage of the monthly VAT return and payroll.